Claude Duet, Anthropic's proactive agent for work, serves as a place to coordinate other Claude products. From its app, users can start a project or a Claude Code session and choose what it can read and act on. Claude Duet can message the user's Claude Code sessions and projects without a permission card each time, and Auto mode checks each message. It is designed to still ask the user about significant requests.